**Troubleshooting a Python session behind Claude's bash tool**

These entries apply to an application that serves the Claude API's bash tool (`bash_20250124`) from a long-lived `/bin/bash` process started with `subprocess.Popen`.

**Reading output never returns, even for `ls`.** The code is probably waiting for end-of-file, which a pipe attached to a live shell never delivers. Print a sentinel, meaning a marker line, after every command and stop reading when it shows up. Generate a new one per call:

```python
sentinel = f"__CLAUDE_BASH_DONE_{uuid.uuid4().hex}__"
process.stdin.write(f"{command}\necho {sentinel}\n")
process.stdin.flush()

output = []
for line in process.stdout:
    if sentinel in line:
        break
    output.append(line)
```

**One command hangs and the session is stuck.** Its sentinel never arrives, so the loop above waits forever. Add a timeout that kills the shell along with every process it started, then restarts the session. Pass `start_new_session=True` to `Popen` so bash gets a process group of its own, which lets the timeout reach every child.

**Error messages are missing from tool results.** Reading only stdout leaves stderr out. Set `stderr=subprocess.STDOUT`, which interleaves both streams in order, so each error appears where it occurred.

**A tool call arrives with no `command`.** Check for a restart request first. For a block in `response.content` with `type == "tool_use"` and `name == "bash"`, a truthy `content.input.get("restart")` means the application should kill the process, wait for it, start a new one, and answer with text such as "Bash session restarted". Only otherwise does it run `content.input.get("command")`.